**ChEMBL and Open Targets connectors for Claude**

ChEMBL and Open Targets are two Claude for Life Sciences connectors that are relevant to drug discovery. The ChEMBL connector gives Claude a manually curated repository of bioactive molecules with drug-like properties, along with their biological targets and quantitative activity measurements. The Open Targets connector gives Claude the Open Targets Platform, which is used for identifying and prioritizing therapeutic drug targets based on disease associations.